**Q: A colleague told me our keys shouldn't go in environment variables for Claude Code cloud sessions. Is she right, and what about local sessions?**

She is right. Anthropic's enterprise guide to securing coding agents (November 23, 2026) says that for cloud sessions, organization Owners should store keys as Network secrets on shared environments, never as environment variables.

Local sessions are protected differently, through managed settings. The guide says to block credential files with Read deny rules, so the agent can't read them, and to set credential masking with `sandbox.credentials`. Credential masking lets a command sign in without ever holding the real value of the credential.